**New to Managed Agents here. What does a scheduled deployment do if its environment or vault gets archived? Does it just keep failing on every tick?**

It fails once and then pauses. An archived environment or an archived vault is an unrecoverable session-creation error for a scheduled deployment (beta), the resource that starts agent sessions on a cron schedule. The trigger that hits the problem records a failed deployment run and pauses the deployment. You can read the cause from either place, because the deployment's `paused_reason.error.type` mirrors the failed run's `error.type`. For an archived environment, the failed run carries an error like this:

```json
"error": {
  "type": "environment_archived_error",
  "message": "environment `env_01abc` is archived"
}
```

Here `paused_reason.error.type` would also read `environment_archived_error`.